Approving a family of tools from one MCP server in Claude Code takes a single wildcard rule, such as `mcp__github__get_*`. Covering several servers with a wildcard in the server position isn't possible for approvals: the server has to be named in full in the `mcp__<server>__` prefix, and only the tool name after that prefix may carry a `*`. This limit governs MCP rules written in `permissions.allow`, the array of tool uses that Claude Code approves without asking.